**Q: Sketching a state machine for Claude API Server-Sent Events. I had `message_delta` interleaved with the text chunks, since both have "delta" in the name. Right or wrong?**

Wrong for a simple text reply. The text chunks are `content_block_delta` events, and `message_delta` is a message-level update that comes after the block has closed. The sequence runs:

```
message_start
content_block_start
content_block_delta
content_block_stop
message_delta
message_stop
```

`message_start` opens the stream. The three content block events sit in the middle, with `content_block_delta` firing for each token or chunk. Following `content_block_stop` is `message_delta`, which holds `stop_reason` and usage. `message_stop` fires once and ends the stream.